Late on a Friday, an engineer at an agricultural supplier suspects that someone has taken over the link between Claude and the company's ordering system. The runbook says nothing about who owns the traffic or whom to tell outside the company.

That link is a Claude Enterprise MCP tunnel, which carries requests from Anthropic to MCP servers inside the supplier's network. The shared responsibility model answers both questions. All content and traffic that transits the tunnel is the responsibility of the organization running it. Notifying the Anthropic account team on suspicion of a compromise is also the organization's task.

He should add the account team as a contact in the runbook and notify them now, because suspicion is the trigger. Exposure of both the connect token and the setup token, a private key, or an Owner's account calls for responding as to a compromise.